**What does a useful end-of-session note from a Claude agent actually look like, line by line?**

Here is a sample `progress.txt`, the freeform notes file for a task that runs over several context windows:

```text
Session 3 progress:
- Fixed authentication token validation
- Updated user model to handle edge cases
- Next: investigate user_management test failures (test #2)
- Note: Do not remove tests as this could lead to missing functionality
```

The top line labels the session. Two lines then record finished work. The "Next:" line names the upcoming job, the `user_management` test that is marked failing as test #2 in the companion `tests.json` tracker. The last line, "Note:", carries a standing warning against removing tests.